Every time a podcast episode stalls, its producer opens an AI tool and starts typing, hoping that something useful will come back. He rarely stops to ask what is wrong with the episode. The step he is skipping is called Problem Awareness in Claude Academy's AI Fluency for Creative Work course.

Problem Awareness is the first of the three components of Delegation, the course's way of deciding what work goes to AI. It asks you to be clear on the problem you are actually solving before reaching for a tool. The producer would therefore leave the tool closed until he can say whether the trouble lies in the structure, the interview material or the opening. Platform Awareness and Task Delegation, the second and third components, wait until he has that answer.